A veteran history teacher spends most evenings writing quizzes. She would like those hours back but does not want software choosing what her students learn. Anthropic describes a division of labor for Claude for Teachers, its free offering for US K-12 educators and districts, that leaves the choice with her. According to Anthropic, the teacher asks Claude for a lesson or a quiz and Claude drafts it in minutes. The teacher then reviews the draft, adjusts it and decides what is right for the class. In her case, she would request a quiz on her current unit, read through the questions, rewrite or drop any that do not suit her students, and hand it out only if she is satisfied. Anthropic says the result is time returned for teaching.